"Classify first, deep-read second" is the rule that the Claude for Manufacturing `onboarding` skill applies to files a plant drops in during setup. The first pass reads only a header row or a first page, enough to decide what each file is and which onboarding step it routes to. Only a file that routes to a step is read in full, and only for what that step needs. A file that cannot be identified goes to the gaps list, where it is named and asked about in one line.